A construction firm's site diaries stopped getting summarized, and the vendor's on-call engineer can't decide whether to wait, fix something, or escalate. The logs show 400 errors with `human_review_exemption_not_approved`.

The vendor runs this customer in a workspace with Enterprise Frontier Safeguards (EFS) on. Two features that a customer's approval can cover guide the decision: `storage` and `human_review_exemption`. The engineer reads the state of both and allows a few minutes.

- **Either is still `inactive` after a few minutes.** The fix for an inactive feature applies. It begins by checking whether the customer was marked as eligible while the vendor had only the zero data retention (ZDR) terms.
- **Both are `active`, yet refusals continue a few minutes later.** The engineer asks the Anthropic account team.